**Q: Our loop sleeps every time Claude calls `wait`. Are there cases where it shouldn't?**

Two of them. With async tools on the Claude Messages API, holding a `wait` call means leaving it unanswered for a while. Skip the hold when no call is running, since no result can arrive; Claude can call `wait` in any response once the wait tool is declared. Also skip it when the same response calls another tool. One `user` message answers every call of a response, so a hold would delay that other tool's first result. This second case includes a server tool call or an MCP connector call that has no result. In both cases, answer the `wait` call without holding it.